**TDD with Claude Code: what's the sequence?**

Test-driven development in Claude Code runs in four steps:

1. Share the files relevant to your feature so Claude has context.
2. Ask Claude to think of test cases, and tell it specifically not to write any code yet.
3. Pick only the tests that look relevant to your feature, and ask Claude to implement those.
4. Ask Claude to write code that passes the tests. It iterates on a solution until they pass.

Two details are easy to skip. Step 2 is for ideas only, so state the no-code instruction explicitly. Step 3 includes your own filtering: you choose which proposed tests get written rather than accepting the whole list.